**Reference tour: the files of Claude for Manufacturing**

Claude for Manufacturing, an Anthropic plugin for plant work, divides its files into three groups.

**`skills/`** holds the seventeen skills. Twelve are atomic and five are chains. A reader starts with a skill's `SKILL.md`, which is its entry point, and finds the detail in that skill's `reference/` folder.

**`shared/`** holds material that is common to the skills:

- the rules that every skill links, on approval gates, computed figures, replies and saved pages, and live dashboards
- the contracts, in `shared/contracts/`
- the plant setup script, in `shared/scripts/`

Version 1.0.3 has 11 contracts. They define the handoffs between skills and the records kept by the dashboards and the plant setup.

**`.claude-plugin/` and `.mcp.json`** hold the plugin manifest and the one declared connector, which is Autodesk Fusion.

**Running the checkout.** Someone working from a local copy starts the plugin with the following command and then says "set us up":

```
claude --plugin-dir .
```

A checkout is not required. The ordinary route is to install Claude for Manufacturing from the Claude plugin directory and say the same three words.

**Before filing a bug or a patch.** The maintenance notice at the top of the plugin's README describes a reference implementation that is "Not actively maintained or monitored, and not accepting contributions." An issue or pull request may go unanswered, and the project comes AS IS, without warranty.